Old recipe cards are often hard to use: the ink has faded, the paper is damaged, the writer used abbreviations, and the measurements are loose. A photo or file of such a card can be uploaded to Claude, which makes out the handwriting, interprets the shorthand and recognizes the recipe's structure despite the wear. If the cook also wants exact amounts in place of vague ones and clearly written steps, those are things to ask Claude for in the same prompt.